The same kind of client and server can exchange messages over standard input/output in one setup and over WebSockets in another. The Model Context Protocol (MCP) allows this because it does not tie an MCP client and an MCP server to one communication channel. The name for this property is transport agnostic, and it lets the connection method vary from one deployment to the next.